Decide what outcome you want from a Claude Code command, and the right flag follows. A printed result from a non-interactive run calls for `claude -p "<task>"`, with `--bg` left out. A background session to attach to later with `claude agents` calls for `claude --bg "<task>"`, and it needs no `-p` or `--print`, since the task text is the positional prompt argument. Choosing one of these forms resolves the `--bg and --print conflict` message that v2.1.198 and later show when both flags are present.